An engineering manager has kept automated code review on an Opus model because the higher tier cost too much. He asks whether that arithmetic still holds. The company behind Devin answered for its own workloads on Anthropic's Claude Platform page: "We're moving our Opus 5 traffic in Devin to Claude Fable 5.1 on launch day." It gave two reasons. In its testing, Fable 5.1 matched or edged out Fable 5 at a lower cost per task. It also said the new cache read pricing, the rate for tokens read from the prompt cache, made a Fable-class model "finally economical" for workloads it had kept on Opus, starting with code review. The page lists Fable 5.1 cache reads at $0.25 per million tokens, against $10 for input.